DXC's Claude-powered workers' compensation Smart App, an agent built for one job, has already cut the share of the pre-injury average weekly earnings calculation that needs human judgment from 70% to 20%, Anthropic's DXC customer story reports. That calculation sets an injured worker's payments during recovery. DXC executive Bill Pieroni expects the share eventually "gets whittled to nothing." For him the feedback loop is the point: "Every decision and outcome becomes the signal for the next one."